**Direct API calls, CLIs and MCP compared**

Anthropic's article "Building agents that reach production systems with MCP," published April 22, 2026, describes three ways teams connect AI agents to external systems: direct API calls, command-line interfaces (CLIs), and the Model Context Protocol (MCP). What separates them, in Anthropic's account, is whether a common layer sits between agents and services, and how far that layer reaches.

| | Direct API calls | CLI | MCP |
|---|---|---|---|
| How the agent connects | It writes code that issues HTTP requests in a code-execution sandbox, or uses a generic function-calling tool. | It runs a command-line tool in a shell. | It connects to a server that exposes the system's capabilities. |
| Common layer | There is none. | There is one, but it is thin. | The protocol itself is the layer. |
| Auth | Each integration handles its own. | The CLI uses its own mechanism, usually a credential file on disk. | Auth is standardized, along with discovery and rich semantics. |
| Good fit | One agent talks to one service, or a few integrations are not reused across agent platforms. | Integrations are quick and permissive, in local environments and sandboxed containers. | One remote server must reach any compatible client, in any deployment environment. |
| Cost or limit | At scale, every agent–service pair becomes a bespoke integration. | Mobile, web and cloud-hosted platforms that expose no container are hard limits. | It takes a little more upfront investment. |

Most teams start with direct calls, according to Anthropic, and the trouble they meet at scale is called the M×N integration problem. CLIs are fast and lightweight and lean on tooling that already exists. MCP's compatible clients include Claude, ChatGPT, Cursor, VS Code and more, and the extra investment buys a portable integration with the semantics a feature-rich agent integration needs.